**Q: I'm publishing a skill to our Claude organization and plan to mark it "Required." That guarantees everyone gets it, correct?**

No, your selection is only a proposal. On Team and Enterprise plans, you publish by opening the skill in Customize > Skills and clicking "Publish to org," which submits it to the organization's library. If your organization requires review, you choose how you'd like it offered (Available to install, Installed by default, or Required), optionally add release notes for the reviewer, and submit.

An owner, or someone with permission to review requests, then checks the skill. The reviewer sees your choice preselected and can change it. The reviewer also decides who gets the skill: everyone or specific groups.